**Getting Claude to answer from your own documents**

To have Claude answer questions using information in your documents, you first split them into chunks, turn every chunk into a numerical embedding, and keep those embeddings in a vector database. Once a user asks something, you embed the question, use cosine similarity to locate the closest stored embeddings, place the matching chunks in a prompt beside the question, and send that prompt to Claude. These seven steps, from chunking through to Claude's response, make up the complete RAG pipeline, short for retrieval-augmented generation.